No header bookkeeping is needed when you call beta resources of the Claude API through the Anthropic CLI (`ant`). The `beta:` prefix on a command is enough for the CLI to attach the correct `anthropic-beta` header, so you shouldn't pass it yourself.

```sh
ant beta:sessions:events list --session-id session_01...
```

The one case for intervening is when you want to override what the CLI would send, and the flag for that is `--beta <header>`.